**Q: Claude Desktop on 3P + Microsoft Foundry, users signing in with Entra ID. Which config keys?**

Distribute two keys in the managed configuration: `inferenceFoundryTenantId` and `inferenceFoundryClientId`. They hold the Directory (tenant) ID and the Application (client) ID from your Entra ID app registration. For the sign-in flow, the default is device code, and you get it without setting `inferenceFoundryAuthFlow`. If you want the browser flow or the broker flow (the operating system's native Microsoft identity broker) instead, set `inferenceFoundryAuthFlow` as a third key, with the value `browser` or `broker`. These keys sit alongside `inferenceProvider` set to `foundry`, the Foundry resource name, and `inferenceCredentialKind` set to `interactive`, which the app needs before it shows the sign-in page.